The security-guidance plugin, when installed with **Install for you (user scope)**, loads in new local Claude Code sessions on that machine. It does not carry over to cloud sessions, because a Claude Code cloud session doesn't load plugins from your user settings. Plugins that an organization distributes through managed settings are a separate mechanism from a personal user-scope install.